**Our listener for Claude Managed Agents sessions sometimes logs an empty consultation even though the advisor ran. We stop listening at `session.thread_status_idle`. What are we missing?**

You're probably stopping too early. Advice from an advisor, the model that the session's primary thread consults mid-turn, reaches that thread as an `agent.thread_message_received` event. Managed Agents (beta) doesn't guarantee that this event comes before the advisor thread's `session.thread_status_idle` and `session.thread_status_terminated` events, so neither one means the advice has been delivered. Watch for `agent.thread_message_received` with `from_agent_name` equal to `anthropic.advisor` instead.

Check too that you aren't looking for `advisor_tool_result` blocks. Those belong to the advisor server tool on the Messages API, whereas Managed Agents delivers advice through thread events. A failed consultation, or one ended by an interrupt, can also leave you without advice. Amazon Bedrock has no advisor models.